**How do I undo something I set with `applyFlagSettings()`? I tried `undefined` and nothing happened.**

Pass `null`. In the TypeScript Agent SDK, `undefined` has no effect in `applyFlagSettings()` because JSON serialization drops it.

```typescript
const q = query({ prompt: messageStream });
await q.applyFlagSettings({ hooks: null });
```

After clearing, most keys fall back first to a value that the `settings` option of `query()` set at startup, then to lower-precedence sources.

`model` behaves differently: a cleared `model` resets to Claude Code's default model, even when a settings file sets `model`. Three other keys, `effortLevel`, `agent` and `ultracode`, also reset session state instead of falling back. The method is only available in streaming input mode.